Reviewing an inherited Python codebase for a homework-help tutor on Claude Opus 5.5, a new maintainer wants to know which lines alter history between requests. It matters because the Claude API's preserved-thinking prefix check verifies a replayed `thinking` block only when the conversation before it is unchanged. Two patterns are the typical culprits:

```python
history = messages[-N:]
```

This slice, like any keep-last or window-size logic, leads to the break `rolling_truncation`.

```python
summary = summarize(messages[:-k])
tail = messages[-k:]
```

Sending that summary with that tail leads to `tail_kept` or `compaction_summary`.

Two less obvious cases also report as `tail_kept`. One is keep-first truncation, where the student's opening message survives while a run of older turns is cut. The other is a summary that the conversation record, meaning what each block's signature records about the conversation, cannot see.